Test cases for a Claude support chatbot have to account for a range of interactions, and a team gets a good sense of that range by dividing its ideal customer interaction into individual tasks. Some teams find it helpful to see the result as a picture, with the points where a conversation can change direction depending on the user's request. Anthropic's customer support agent guide describes that picture as an interaction flowchart of conversation inflection points.